**`stop_reason` `refusal`: two things a Resumable Messages client must not do**

`refusal` is a `stop_reason` that places two limits on an application using Resumable Messages, the Claude API beta (header `resumption-2026-10-08`) that continues one assistant turn across requests. First, any tool calls in the refused response are not to be run. Second, output from a block that was cut off can't be shown. At other stops, a client may display that partial output from `incomplete_content` or from the block's stream events, and `refusal` is the single exception.